**What happens to `EndConversation` if my Claude Code deny rules block every tool with `"*"`?**

It goes away with the rest. EndConversation, the tool that ends the current session, ignores deny rules while any other tool remains. When your deny rules remove every other tool and also match `EndConversation`, as `"*"` does, Claude Code removes it so that it isn't left as the only tool. The exception is an allow rule that names `EndConversation` explicitly, which keeps the tool.

A deny list that removes every other tool but doesn't match `EndConversation` behaves differently: the tool stays in place.